Two brothers each want Claude to work with their MSN email. Daniel, a retired bus driver, pays nothing for Claude and assumes he would need an upgrade or some IT person's approval. Marek signs in through the Team plan at the architecture firm where he works, and he can't find the choice at all.

Daniel needs neither thing. Connecting a personal Microsoft account to Claude, meaning an Outlook.com, Hotmail, Live, or MSN account, works on the Free, Pro, Max, and Ultra plans, and no admin is involved. He can add the Microsoft 365 connector in Connectors on the web and pick Personal account himself.

Marek's plan explains what he sees. Team and Enterprise plans aren't shown the personal account option, so its absence on his firm's Team plan is expected.